How will Anthropic know that a token really came from Okta? A developer at a solar installer asks this while connecting a quote-explanation service to the Claude API, and starts drafting an email with Okta's verification keys attached.

No email is necessary. In Workload Identity Federation, the federation issuer is the Anthropic resource describing who signs the workload's tokens, and for Okta it uses discovery mode. With `jwks` set to `{"type": "discovery"}`, Anthropic reads Okta's `.well-known/openid-configuration` discovery document, finds the `jwks_uri` advertised there, and fetches the JWKS (the JSON Web Key Set) from that address.

```json
{
  "name": "okta-prod",
  "issuer_url": "https://acme.okta.com/oauth2/aus1a2b3c4d5e6f7g8h9",
  "jwks": { "type": "discovery" }
}
```

The `issuer_url` must be that of an Okta custom authorization server. These values apply whether they are entered in the Claude Console wizard or sent to the Admin API.